Session creation is the moment when authentication for an MCP server enters Claude Managed Agents (beta, Go SDK). By then the agent already exists and knows the server by name and URL, with no secret in its definition. The credentials for that URL sit in a vault, the object that stores MCP credentials, and the session request references the vault by ID. Secrets therefore travel through `client.Beta.Sessions.New` by way of a vault ID and are kept out of `client.Beta.Agents.New`.

```go
session, err := client.Beta.Sessions.New(ctx, anthropic.BetaSessionNewParams{
    Agent:         anthropic.BetaSessionNewParamsAgentUnion{OfString: anthropic.String(agent.ID)},
    EnvironmentID: environment.ID,
    VaultIDs:      []string{vault.ID},
})
```